Marinas subscribe to a daily weather-briefing service. Its planning note says only "Claude on Google Cloud," and two engineers disagree about where each marina's customer record should be created. Both could be right, because there are two offerings.

The record is a user profile, whose ID attributes requests to an end customer.

- **Claude Models on Google Cloud (Anthropic managed):** user profiles live in your organization on that platform. If you create them there, you link nothing.
- **Claude Models on Google Cloud (Google managed):** user profiles are created in an organization on the Claude API, or alternatively one on Claude Platform on AWS. Each Google Cloud project that sends user profile IDs must be linked to that organization.

Choosing Claude Platform on AWS as the home has a cost: its user profiles don't always report restrictions or bans. Both offerings take the ID in the `anthropic-user-profile-id` header.